API credits included with Claude Max, Ultra, and Team plans affect a Claude Console organization's usage tier in one way only: linking grants a minimum of the Start tier, or of the Build tier when monthly credits are over $200 USD. Claiming the credits changes nothing else about the tier. The credits also don't count toward moving to a higher tier.